An events company runs a venue-scouting assistant on Claude Managed Agents. Most sessions are routine, but planning a large conference calls for more careful work in that one session. The developer wants a normal level for the agent and an exception for special cases.

Managed Agents offers two places for the effort parameter, which controls how many tokens Claude spends when responding. The developer can set `effort` on the agent's model object, or set it in a session's model override. The first suits the agent's everyday level, and the second suits the conference session. This differs from the Messages API, where the setting is `output_config.effort` on the request.

If neither place has a value, a default level applies. For some models that default is not the same as the Messages API default, so an explicit `effort` is the way to get a known level.